`new_tab`, `switch_tab` and `list_tabs` are the tab members of `browser_toolset_20260801` whose return values never reach the model. In the Anthropic TypeScript SDK's beta browser toolset, the model reads the `browser_state` block in their place. A driver author who subclasses `BetaAbstractBrowserToolset20260801` therefore cannot pass information to the model through what these three methods return.